**Worked example: why `tools/browser.py` needed to look one directory up**

In the browser-use-demo quickstart of the anthropics/claude-quickstarts repository, the Python browser tool and its helper files sit in sibling directories:

```
browser_use_demo/browser_tool_utils/browser_dom_script.js
browser_use_demo/browser_tool_utils/browser_element_script.js
browser_use_demo/tools/browser.py
```

Each JavaScript helper has its own job. `browser_dom_script.js`, adapted on 9/23/25 from Microsoft Playwright's `packages/injected/src/ariaSnapshot.ts`, fits Playwright's accessibility tree generation to the browser tools API, with element reference tracking, visibility filtering and output in YAML format. `browser_element_script.js`, modified the same day, finds elements and interacts with them, taking its inspiration from Playwright's approach to targeting elements reliably and calculating coordinates.

Before 10/6/25, `browser.py` built the path to this directory incorrectly. For that file, `Path(__file__).parent` is the `tools` directory, and `browser_tool_utils` is not inside `tools`. The fix climbs one more level, to `browser_use_demo`:

```python
# before
Path(__file__).parent / "browser_tool_utils"
# after
Path(__file__).parent.parent / "browser_tool_utils"
```

The import of `KEY_MAP` from the `browser_key_map` module had a matching mistake, which was corrected on the same date by adding a second leading dot to the relative path:

```
before: .browser_tool_utils.browser_key_map
after:  ..browser_tool_utils.browser_key_map
```

Both 10/6/25 changes move the lookup from the directory that contains `browser.py` to the one above it. The first lets the tool locate its JavaScript utility files, and the second lets it import `KEY_MAP` correctly.